One header from Claude doesn't survive a match with a Bundle credential in Claude Tag, even when the credential sets some other header. The rule covers every credential type that the Claude Tag API manages: `bearer`, `basic`, `gcp_service_account_key` and `oauth2_jwt_bearer`. When Claude's request matches such a credential, the header that Claude Tag strips from what Claude sent is `Authorization`. The API is in beta and available to Claude Enterprise organizations only.